**From Evaluation to Rollout: The Stages of Harvey's Adoption of Claude**

Anthropic's case study of the legal AI company Harvey describes how Claude came to be offered on Harvey's platform. The stages ran as follows.

**Stage 1: Testing.** Harvey evaluated models for its platform expansion using three pillars. The first was BigLaw Bench, its proprietary benchmark of real-world legal tasks. The second was real-world product environments. The third consisted of unstructured assessments carried out by both AI researchers and legal researchers.

**Stage 2: The decision.** Claude, whose version the case study does not specify, showed statistically significant improvements on complex workflows where long-context reasoning is essential. Harvey was also committed to offering customers choice, and the two factors together made the case for adding Claude.

**Stage 3: Integration.** Harvey brought Claude onto its enterprise platform in under a month. During that work it had to meet security and privacy standards, follow strict compliance protocols, and roll out significant capacity across multiple regions in line with local data processing requirements. Niko Grupen, Harvey's Head of Applied AI, said of the collaboration: "Working with the Anthropic team has been a real delight. We've had support from day one—from leadership all the way to the implementation team."

**Stage 4: Early response.** Grupen reported that the first feedback from beta testers had been "quite strong."

**Stage 5: Plans.** Looking ahead, Harvey intended to give Claude a larger role where deep reasoning matters most. The interplay between models and agents, especially in products like its Workflows offering, held particular interest. "We're optimistic about how we can evolve and grow together," Grupen said.